**Q: Our subsidiary list is a messy spreadsheet. I assume the corporate-legal plugin needs a polished org chart, so I should just answer its setup questions from memory?**

No, upload the spreadsheet. The Entity Management module (Part 2E) of the cold-start-interview skill in Anthropic's claude-for-legal corporate-legal plugin begins by asking for an org chart or entity list, "even a rough one, even a spreadsheet", and says this is faster and more accurate than answering from memory. From the upload it extracts entity names and types (Corp, LLC, Ltd, branch and so on), each entity's jurisdiction of formation, the ownership chain and percentages, and any entities flagged as dormant or inactive. If active, the module takes 2–3 minutes and writes its results to `## Entity Management` in the plugin config.